**Does the Claude Java SDK throw anything more specific than a generic exception?**

I was about to write my own exception hierarchy for API failures. Before I do: is there one already?

**Answer:** There is. The Claude API Java SDK ships typed exceptions, meaning separate exception classes that you can name in a `catch` clause, and groups them in the package `com.anthropic.errors`. Among them are `AnthropicServiceException`, `RateLimitException` and `NotFoundException`. Those three are examples, and the package contains others.

```java
import com.anthropic.errors.AnthropicServiceException;
import com.anthropic.errors.NotFoundException;
import com.anthropic.errors.RateLimitException;
```

Browse `com.anthropic.errors` in your IDE to see the remaining classes before deciding whether a custom hierarchy adds anything for your application.